**`SetPos` coordinates in Zoom Custom UI**

`SetPos` places a video element in the Custom UI of the Zoom Meeting SDK for Windows, and the `RECT` it takes is measured relative to the video container's client area. Screen coordinates are not used. Video elements are logical render regions within the container rather than separate windows. In the layout example from the partner-built Zoom plugin in anthropics/knowledge-work-plugins, the active speaker's rectangle starts at `0, 0`, with `width` and `height` taken from the container's client rectangle:

```cpp
RECT activeRect = { 0, 0, width, (int)(height * 0.7) };
pActiveElement->SetPos(activeRect);
```